**Exceptions raised by `rename_session()` (Python Agent SDK)**

`rename_session()`, the Python Agent SDK function that sets a session's custom title, raises two exception types. `ValueError` is raised when `session_id` is not a valid UUID or when `title` is empty. The title must be non-empty after whitespace is stripped. `FileNotFoundError` is raised when the session cannot be found.

```python
from claude_agent_sdk import rename_session

try:
    rename_session("550e8400-e29b-41d4-a716-446655440000", "Refactor auth module")
except ValueError:
    print("Invalid UUID or empty title")
except FileNotFoundError:
    print("Session not found")
```